A mobile developer on a fitness app is writing a short guide for teammates. He wants to list exactly which things Claude can make, look at, and edit by a dedicated tool in the team's experimentation setup.

The Statsig connector for Claude lists create, read and update tools for three resource types: gates, experiments, and dynamic configs. That makes nine tools following one naming pattern:

```
gate_create            gate_read            gate_update
experiment_create      experiment_read      experiment_update
dynamic_config_create  dynamic_config_read  dynamic_config_update
```

His guide should carry the conditions too. Creating resources and changing configuration needs write access, and updates require confirmation. Statsig project permissions and review requirements apply. A teammate may also not get all nine, since the available tools depend on each person's access and project configuration.